Safety-focused Clio is a different version of Clio, Anthropic's data analysis system, that Anthropic uses to improve its safety systems. Results from safety-focused Clio runs can be linked back to individual accounts, unlike the anonymized, aggregate output of Clio's research and product-usage analysis. Anthropic puts strict access controls in place so that only a small number of authorized staff can view these results.